Priya runs the platform team at a logistics company. Her developers sign in to Claude Code through a Claude apps gateway, and she wants their token counts and costs to appear in the monitoring system the company already operates.

The gateway relays OpenTelemetry Protocol (OTLP) exports from Claude Code to each collector listed under `telemetry.forward_to` in `gateway.yaml`. Each entry takes a `url`, optional `headers`, and optional switches for the three signals:

```yaml
telemetry:
  forward_to:
    - url: https://otel-collector.internal.example.com
      headers:
        Authorization: ${OTLP_TOKEN}
      metrics: true
      logs: false
      traces: false
```

Priya leaves the signal path, such as `/v1/metrics`, off the URL because the gateway appends it. `${OTLP_TOKEN}` resolves to an environment variable at boot, and boot fails if that variable is undefined. A second collector goes in as another list item. The gateway reads the file once, at startup.